# Frequently asked questions: adding system instructions late in a Claude conversation

**What is a mid-conversation system message?**
It is a `{"role": "system"}` entry that you append to `messages` in the Claude Messages API, at the spot where a new instruction should begin to apply. Claude receives it as a system instruction, not as ordinary user text. Everything before it is unchanged, so the next request still reads that earlier prefix from the prompt cache.

**Which models accept it?**

- Fable: `claude-fable-5-2`, `claude-fable-5-1`, `claude-fable-5`
- Mythos: `claude-mythos-5-2`, `claude-mythos-5-1`, `claude-mythos-5`
- Opus: `claude-opus-5-6`, `claude-opus-5-5`, `claude-opus-5`, `claude-opus-4-8`
- Sonnet: `claude-sonnet-5-6`, `claude-sonnet-5-5`
- Haiku: `claude-haiku-5-5`

**My model is not on that list. What now?**
Two paths remain: migrate to one of the listed models, or put the instruction in the request's top-level `system` field.

**Does Managed Agents work the same way?**
The goal is the same, but the mechanism is an event. Send a `system.message` event, and the instruction holds for that turn and every turn after it. Editing the agent's own `system` field is not an alternative, because that field cannot change during a session.

**Does Anthropic keep these messages on the server?**
For the Messages API feature, nothing is stored server-side after the response. The feature is a matter of request shape: the appended message travels through the standard inference path. It is eligible for zero data retention (ZDR), and restrictions apply to Covered Models.